**Q: Git status after compaction in Claude Code: stale copy from startup, or current?**

Current, provided the session began with one. If your Claude Code session started with a git status snapshot, Claude Code reads a fresh snapshot from your repository after compaction, the step that summarizes the conversation history to fit the context window. Claude therefore gets the repository's state as read at that point instead of the one captured at startup, which matters when files were edited along the way. The refresh is tied to that condition: it applies to sessions that had a git status snapshot at the start.